bulk-upload-photos, a skill in the Claude marketplace plugin Bulk Photo & Video Upload for Etsy, uploads product photos to one or many Etsy listings. The photos can come from a folder or from links, and the skill matches each file to its listing before uploading. It is intended for sellers who want to add, bulk upload or import photos to their Etsy listings.